A systems administrator, Mateo, syncs group membership from his company's Claude Enterprise organization into an internal directory each night. His script decides it has finished by counting rows: if fewer came back than he asked for, it stops. He would prefer a direct signal over arithmetic.

The response of the Claude API's List RBAC Group Members endpoint includes one. The boolean field `has_more` indicates whether further results exist in the page direction that was requested. A value of `true` means more members remain, and Mateo's script sends another request with the `next_page` token as the `page` query parameter. A value of `false` means there are no more results in that direction.

The reference example response shows `"has_more": false` next to a `next_page` that is still a string, so `has_more` is the field to check. The RBAC Groups API is restricted to Claude Enterprise organizations.